# Self-check: true or false about Claude Managed Agents cloud sandboxes

A cloud sandbox is the isolated Linux container that a Claude Managed Agents session gets from a `type: cloud` environment. Judge each statement, then read the answer.

**1. "Cloud sandboxes are exclusive to the Claude API."**
False. Besides the Claude API, Claude Platform on AWS and Claude Models on Google Cloud (Anthropic managed) offer them. The status is beta on each of the three.

**2. "The API behind cloud sandboxes is listed for all models on those platforms."**
True. Cloud sandboxes come through the Managed Agents API, a beta API whose listing for the Claude API, Claude Platform on AWS and Claude Models on Google Cloud (Anthropic managed) reads "all models".

**3. "No form of Managed Agents can be used with zero data retention (ZDR)."**
False, because of one exception. Managed Agents is not ZDR-eligible, except for self-hosted Managed Agents under Legacy ZDR. Self-hosted means that the sandboxes run on your own infrastructure.

**4. "A cloud sandbox qualifies for the Legacy ZDR exception because each session starts in a fresh container."**
False. The exception names self-hosted Managed Agents only, so a `type: cloud` environment remains ineligible for ZDR. A fresh container per session describes isolation between sessions, and session transcripts persist until you delete them.

**5. "HIPAA eligibility depends on which Managed Agents sub-feature is in use."**
False. Managed Agents is not eligible for HIPAA, and that holds for every sub-feature, cloud sandboxes included. The self-hosted exception in item 3 concerns ZDR, and the HIPAA status carries no such exception.